Custom data retention periods on a Claude Enterprise plan, which control how long Claude stores chats and projects, are set in three steps:

1. Log in to your Owner Enterprise plan account.
2. Set the desired retention period, with a minimum of 30 days.
3. Save the changes.

Saving immediately and permanently deletes any data that falls outside the new period.